A technical lead at a language school, Farida, is estimating the work of moving from one Zoom toolkit to another. She wants to know what changes when her Windows app shows a participant's video or shared screen.

The Zoom plugin's singleton hierarchy guide for the Video SDK on Windows (in anthropics/knowledge-work-plugins) compares the two SDKs on these points. Video subscription differs: the Meeting SDK uses per-user renderers, while the Video SDK uses a per-user Canvas or Pipe, where the Canvas is rendered by the SDK and the Pipe delivers raw frames. Depth differs as well: the Meeting SDK's object tree goes at most 4 levels down, and the Video SDK's at most 5.

For share subscription, the guide gives the same entry for both SDKs: it goes through the `IZoomVideoSDKShareAction` that the callback supplies. By that comparison, Farida's video subscription code is the part with a different model.